**Q: I want my agent to hand pieces of work to helper agents. I assumed the Messages API had a feature for that. Where is it?**

The raw Messages API has no such primitive, so there you would have to build delegation yourself. The Claude Agent SDK (Python, as used in Anthropic's Agent SDK workshop) offers helper agents directly under the name sub-agents. Two pieces make them work: `AgentDefinition`, the pattern you use to define a sub-agent, and the `Task` tool, which the main agent calls to invoke one. Neither `Task` nor `AgentDefinition` exists in the raw API. If delegation is central to your design, the SDK saves you from writing your own version.